In a translation agency's project portal, clicking the control for connecting a client's Claude organization starts a login. The developer had reused the link target `/auth/claude` from the login page, which is the sample path for starting a sign-in. In Claude Platform OAuth, the Linked billing button needs its own target: its `href` points to the route in the application's back end that starts the approval. Anthropic's sample uses `/claude/billing/link`:

```html
<a class="claude-button" href="/claude/billing/link">
  <!-- inline Claude logo SVG -->
  Link your Claude organization
</a>
```

The route belongs to the portal's own back end, so the `href` names whichever path starts the approval there. As a Beta Service, Claude Platform OAuth can change its endpoints, parameters and behavior, and it might not be suitable for production use.